**Q: Should a `session.error` event make my PHP loop bail out of the Claude Managed Agents stream? And is the message always there to print?**

In the PHP SDK's streaming pattern, the loop prints the error and carries on. Only status events end it: `session.status_terminated`, or `session.status_idle` with a stop reason other than `requires_action`.

Read the message defensively, in case the error object or its message is missing:

```php
if ($event->type === 'session.error') {
    printf("\n[Error: %s]", $event->error?->message ?? 'unknown');
    // no break here
}
```

The nullsafe operator `?->` covers a missing error object, and `?? 'unknown'` supplies a fallback when no message is available. With both in place, the line prints something either way and the `foreach` moves to the next session event.